A facilities coordinator is opening a new office floor and wants software to add the new bookable spaces, adjust their details, and remove the old ones, while staff merely browse what exists. The granular-scopes reference in the Zoom plugin, part of Anthropic's knowledge-work-plugins repository, treats those two jobs differently for Zoom Workspaces. Creating, updating and deleting a workspace are listed only with `:admin` OAuth scopes: `workspace:write:workspace:admin`, `workspace:update:workspace:admin` and `workspace:delete:workspace:admin`. Browsing shares one scope across three endpoints. List workspaces, Get a workspace, and List workspace additional information with time range all use `workspace:read:list_workspaces` or `workspace:read:list_workspaces:admin`. Getting a single workspace therefore uses the listing scope rather than `workspace:read:workspace:admin`.